Skipping already-seen events during a reconnect can hide work that is still owed. While PHP code reads a Claude Managed Agents session's history, it should look for `agent.tool_use` or `agent.mcp_tool_use` events where `$event->evaluatedPermission === 'ask'` and no confirmation or result exists yet. Those calls remain paused for a decision, just like new ones on the live stream. Each is answered with allow or deny through `ManagedAgentsUserToolConfirmationEventParams` (Claude PHP SDK 1.0.0+), shown here denying a call because nobody is watching the run.

```php
use Anthropic\Beta\Sessions\Events\ManagedAgentsUserToolConfirmationEventParams;

// $event is the unanswered tool-use event
$client->beta->sessions->events->send(
    $session->id,
    events: [
        ManagedAgentsUserToolConfirmationEventParams::with(
            result: 'deny',
            toolUseID: $event->id,
        ),
    ],
);
```